**Trying an AI-drafted fix without touching real code**

Rafael leads a backend team and is curious whether AI can help close security flaws, but he is wary of anything that changes code without a human's say. He would like to see the whole process once before trying it on his own repository.

The "find and fix" part of Anthropic's workshop "Cyber at the Frontier, Level 1: Defend at the Speed of AI" shows it. Participants take one flaw from scan to a draft fix using the Claude Security plugin. They do this in a guided browser simulation, walking through the plugin step by step. They read the plugin's checked findings and then review a draft fix, which a person approves. For Rafael, that last point matters most: the fix in this exercise is a draft, and approval rests with a person.